The Crustdata plugin for Claude lists two tools for jobs and four for social posts on its Claude marketplace page. They correspond to two of the plugin's listed abilities, searching job postings and searching social posts.

Job tools:
- `crustdata_job_search`
- `crustdata_job_search_live`

Social post tools:
- `crustdata_social_post_search`
- `crustdata_social_posts_by_keyword_v2`
- `crustdata_social_posts_v2`
- `crustdata_get_twitter_posts`